Every morning Diego, who leads a mobile team, pastes the same saved paragraph into Claude Code before his team meeting. He would like a short typed shortcut that runs his own JavaScript and prints a summary.

A Claude Code mod can add this as a slash command in two steps: register the name in a `session.start` hook, then handle the `command.run` event for that name. `$` is the mods API that every hook receives.

```javascript
on('session.start', async ($, e, next) => {
  await $.command.register({ name: 'standup', description: 'Summarize what changed today', argumentHint: '[days]' })
  return next(e)
})

on('command.run', { command: 'standup' }, async ($, e) => {
  return { text: 'Summary for the last ' + (e.args || '1') + ' day(s): ...' }
})
```

The matcher `{ command: 'standup' }` keeps other commands from reaching the second hook. That hook never calls `next`, because the command has no behavior other than the mod's. The name must be one that no built-in command uses.